Variables in memory vanish when a C# client process ends, so they can't tell a restarted Claude Managed Agents client (beta) which custom tools already ran. Storage that outlives the client can. Write the call's ID there first and start the tool second; write the tool's output there first and send the result second. Both writes belong in the function that executes custom tool calls, commonly named `Run` in the event loop, and they have to exist before any reconnect logic is added.